**`validate_archive` compared with `validate_repository`**

`POST /v1/organizations/plugin_marketplaces/validate_archive` takes a `.zip` of a plugin marketplace directory that you upload and reports what a synchronization of that content would do. `POST /v1/organizations/plugin_marketplaces/validate_repository` answers the same question by reading a public GitHub repository. The archive endpoint covers repositories the other one cannot read, for example private ones or those kept on a host other than GitHub. Neither call connects a marketplace or stores any content. Both are part of the Plugins API, which is available to Claude Enterprise organizations with an Enterprise Admin API key.